**Where to get the markup, colors and logo for signing in with Claude**

Building the login page for a remote, Verified MCP connector that offers the beta option to sign in with Claude calls for a button, and writing one from scratch isn't necessary. Its HTML and CSS are available to copy, and the colors and the logo file are published in the same place. All four items come from the documentation page named Claude buttons.